An idle event with `retries_exhausted` can come from a thread that was already `running` in a Claude Managed Agents (beta) session with async tools. The trigger is an `exhausted` error from outside a model request, a `session.error` event whose `retry_status` has the type `exhausted`, that comes after the server resumes its work on the thread. Scripts are still open when the idle event arrives. When the thread next runs, the server ends all of them, even those that wait on you, and closes their open calls.